Your app sends a request that should bill a customer, and the Claude API refuses it. The customer may have unlinked your app, which Anthropic doesn't report to you. Start by finding the cause of the refusal, and follow up by confirming whether the link still stands. Treating the refusal as the trigger in this way is the "when a request is refused" option for detecting unlinks in Linked billing, a beta feature of Claude Platform OAuth.